**Worked example: a broken-link report under the claude-cookbooks review-issue command**

Suppose a contributor opens an issue in `anthropics/claude-cookbooks` saying that a link in a notebook is broken, and a maintainer runs the command defined in `.claude/commands/review-issue.md`. The placeholder `$ARGUMENTS` holds the issue number.

Claude begins by fetching the issue and its comments:

```bash
gh issue view $ARGUMENTS --repo anthropics/claude-cookbooks --json number,title,body,author,labels,state,comments,createdAt
```

Because the report names a specific notebook, the command has Claude read that file, check whether the broken link actually exists, and search for related issues or pull requests (PRs) that may already address it.

The draft thanks the reporter, and the rest depends on what verification shows. A valid, simple bug leads to an invitation to submit a PR with signed commits. For a valid but complex bug, the reply acknowledges it and says it is on the radar. When a fix has already landed, the reply cites the PR or commit.

Next come labels, chosen from seven: `bug`, `enhancement`, `question`, `documentation`, `duplicate`, `wontfix` and `good first issue`. Here `bug` matches a bug report, and `good first issue`, which marks simple fixes for new contributors, may also fit.

Once the maintainer approves, Claude posts the reply and applies the labels:

```bash
gh issue comment $ARGUMENTS --repo anthropics/claude-cookbooks --body "YOUR_RESPONSE"
gh issue edit $ARGUMENTS --repo anthropics/claude-cookbooks --add-label "label1,label2"
```

If closing is approved too, `gh issue close $ARGUMENTS --repo anthropics/claude-cookbooks` does it, with either `--reason "not planned"` or `--comment "Closing because..."` appended.